**Running setup with a new token: what it fixes**

Running setup with a new token resolves these MCP tunnel setup errors in Claude Enterprise, among others:

- `it has no credential`.
- A 401, once you have ruled out a forward proxy that removes the `anthropic-beta` header. The setup token is no longer valid or is a different credential, such as a connect token or a Developer API key.
- A 404 with `Tunnel not found` when your tunnel ID equals the one on the tunnel's page in claude.ai. The setup token belongs to another tunnel.